**Q: Got a change notification while my cached MCP response still had minutes left. Which one wins?**

The notification wins. In the Model Context Protocol (MCP) specification, version 2026-07-28, a relevant notification that arrives while a cached response is still fresh invalidates that response, and it should be considered immediately stale, however much of its `ttlMs` time-to-live remains.

Relevance depends on what you cached. A `notifications/tools/list_changed` message invalidates a cached `tools/list` result: if tools change partway through a `ttlMs: 300000` window, the client invalidates its copy and can request `tools/list` again. For a cached `resources/read` result, the relevant message is `notifications/resources/updated`, whether it concerns that resource itself or a sub-resource of it.